**I read about appending a deferred tool and announcing it with `tool_addition`. Is that just an MCP trick, or does it have other uses?**

MCP is only one example. The pattern (append to `tools` with `defer_loading: true`, then send a `tool_addition` block in an appended `role: "system"` message, beta `mid-conversation-tool-changes-2026-07-01`) keeps earlier thinking blocks valid on Claude API models with preserved thinking, such as Claude Fable 5.2. It suits two situations. One is any tool that connects after the conversation began: an MCP server, a plugin, or a permission granted mid-session. The other is a large catalogue the model will mostly never use, where tools not yet enabled stay out of `tools` until the turn they become available. A small fixed set is instead declared in full before the first request.